**Every invocation of my Claude Managed Agents handler creates an agent and then a session. It works, so what's it costing me?**

Two things directly. First, orphaned agents accumulate: each invocation leaves behind a persisted agent object that nothing reuses. Second, every invocation pays the latency of `agents.create()` and gains nothing from it.

An agent in Managed Agents (beta) is a saved, versioned configuration meant to be created once, so that call doesn't belong at the top of the hot path. Creating it per run also defeats versioning, including rollback and side-by-side A/B tests.

Move `agents.create()` into a setup script or a guarded `if agent_id is None:` block, persist the returned ID, and let the handler load that ID and call only `sessions.create()`.